**Restricting a Claude Desktop access token's audience to the gateway**

To have an identity provider limit an access token's audience to the inference gateway, Claude Desktop can send a resource indicator as defined in RFC 8707. The indicator goes out both when the user signs in to the gateway and when the token is refreshed. Release v1.30096.1, dated 2026-08-13, added the setting that carries this string: `inferenceGatewayOidc.resource` as an MDM key, or `resource` under `inference.credential.oidc` in JSON. One exception applies: when the identity provider is Microsoft Entra ID, no value should be set.

```json
{ "inference": { "credential": { "oidc": { "resource": "<string>" } } } }
```